**Which pair of limits belongs to the model you call**

Code that prepares images for the Claude API needs two numbers, and the model decides them. When the request goes to Claude 4.7 or a later model, the long edge may reach 2576 px and the image may cost up to 4784 visual tokens; that set of limits is the high-resolution tier. For any other model, the long edge stops at 1568 px and the budget is 1568 visual tokens, which is the standard tier. Visual tokens are counted as `ceil(width / 28) * ceil(height / 28)`.